**Q: If I bypass the conflicts check in `/matter-intake`, I gather the note stays until I delete it myself. True?**

True. Path 3 of the conflicts gate in the litigation-legal plugin's `/matter-intake` skill is allowed only if you explicitly acknowledge the bypass. It preserves the `not-run` status and records an override:

```yaml
conflicts:
  status: not-run               # preserved as-is
  override:
    by: [user name]
    date: [YYYY-MM-DD]
    rationale: [why conflicts were bypassed — permanent record; does not auto-expire]
```

The `conflicts.override` field is visible in every `/portfolio-status`, every `/matter` briefing and every `/matter-update` until it is removed. The skill never removes it. It comes off only through an explicit user edit to `_log.yaml`, made after conflicts are actually cleared.